**`code_execution_20260120` and tool versions**

`code_execution_20260120` is a `type` value for the code execution tool in the Messages API, the tool that lets Claude run Python in a container on Anthropic's side. The date at the end of the value is the tool's version. It appears in the `tools` entry like this in Python:

```python
TOOLS = [{"type": "code_execution_20260120", "name": "code_execution"}]
```

Current versions are listed in the Tool reference, and that is where the `type` value should be copied from.